Claude Consumption Unit rates are part of the pricing for Claude Platform on AWS, the offering in which Anthropic operates Claude and AWS Marketplace handles billing. Anthropic's pricing page gives these rates under its Claude Platform on AWS pricing heading, at https://platform.claude.com/docs/en/about-claude/pricing#claude-platform-on-aws-pricing.